**Q: My Gmail is buried in store promos and newsletters. Is there a Claude tool that can help me clear them without opening every message?**

Yes, Claude in Chrome, the Claude browser extension, is suited to this job. It can scan your Gmail inbox and pick out promotional and marketing emails, newsletters and automated notifications. It then presents what it found as a list for you to look over.

The decision stays with you. You read through the flagged messages, choose which ones should go, and delete them in bulk, which spares you from clicking through the inbox one message at a time. Tell Claude in your prompt what to look for, what to leave alone, and that you want to see the list before anything is deleted.